# Error reference: a Claude Code workflow agent fails after six attempts

In a Claude Code dynamic workflow, the script starts each subagent with an `agent()` call. An agent that goes silent for the whole stall window, the time Claude Code waits for its output, is restarted. Restarts are capped at five, and any you request with `r` count toward the cap. When the sixth attempt stalls too, the `agent()` call fails, and the opening words of the error give the reason.

| Error begins with | Meaning | Response |
| :- | :- | :- |
| `agent stalled on all 6 attempts` | No attempt produced output during the entire window | Lengthen the window if the work really keeps the agent silent that long |
| `agent lost its reply on all 6 attempts` | Each response stream went silent, and a streaming idle watchdog ended it first | A longer stall window won't help; `CLAUDE_STREAM_IDLE_TIMEOUT_MS` sets the watchdog's timeout |
| `agent abandoned after 6 attempts` | The attempts ended in different ways | Read the endings, which the error lists in order |

## Lengthening the window

For a single agent, add `stallMs`, in milliseconds, to its call. This one allows 30 minutes:

```javascript
agent(prompt, { stallMs: 1800000 })
```

For all agents, set `CLAUDE_ASYNC_AGENT_STALL_TIMEOUT_MS`. That variable also affects subagents outside workflows.

## What happens to the run

The outcome depends on how the script made the call. Inside `parallel()` or `pipeline()`, the run keeps going and `null` stands in for the failed agent's result. An agent that was awaited directly ends the run with its error. In either case, ask Claude to relaunch the workflow to try again.